**Predict the result: three shells and `ant auth print-credentials`**

Each scenario starts after a successful `ant auth login`, where `ant` is the CLI for the Claude API. A profile is the stored login. Make a prediction, then read the answer.

*Shell one.*

```sh
TOKEN="$(ant auth print-credentials)"
```

What does `TOKEN` hold? It holds the complete credentials JSON. Without a flag the command never prints a bare token, and a request that puts this value in `Authorization` ends in an empty response or an HTTP/2 protocol error. Headers call for `--access-token`.

*Shell two.* `ANTHROPIC_API_KEY` is exported.

```sh
ant auth print-credentials --access-token
```

Is the output the key or the OAuth token? It is the OAuth token of the named or active profile. An exported key has no influence on credential printing, and the command refreshes the token first when that is needed.

*Shell three.* `ANTHROPIC_API_KEY` is still exported.

```sh
set -a; eval "$(ant auth print-credentials --env)"; set +a
python my_script.py
```

Which credential does the Python SDK use? It uses the API key. The export itself worked: `--env` emits plain `KEY=value` lines for `ANTHROPIC_AUTH_TOKEN`, plus `ANTHROPIC_BASE_URL` when the profile has one, and `set -a` exports them because the lines carry no `export`. With both variables set, though, the key outranks the token. Unset `ANTHROPIC_API_KEY` ahead of the `eval`.

One more question applies to the third shell: does the exported token renew itself? It does not. The token is short-lived, so a long-running script must call `print-credentials` again before expiry.